**SDL2's advantage for Zoom raw video on Linux**

SDL2 is the rendering option labelled lightweight in the Zoom plugin's Video SDK Linux guide, a file in Anthropic's knowledge-work-plugins repository. According to that guide, its advantage is native support for YUV textures. The Zoom Video SDK delivers raw video on Linux as YUV420 frames with separate Y, U and V planes, so an SDL2 renderer can use those planes without first converting them to RGB.